"Where do the agents' passwords for the courier services end up?" asks the new platform engineer at an online florist. The order-tracking agents get those vault credentials from a self-hosted Claude Managed Agents server, and nobody has configured any storage for them.

They are in the server's database, which is where vault credentials stay while `secret_store.type` is unset. To use a secret manager, set it, or `CMA_SECRET_STORE__TYPE`, to `aws_secrets_manager`, `gcp_secret_manager`, `azure_key_vault`, or `hashicorp_vault`. Setting a type makes `secret_store.prefix` (`CMA_SECRET_STORE__PREFIX`) required. The prefix starts the name of every secret that the server creates.

The florist already runs on Azure:

```yaml
secret_store:
  type: azure_key_vault
  prefix: orders-
  vault_url: https://my-vault.vault.azure.net
```

With `azure_key_vault`, the prefix must end in `-`, and `vault_url` is required too.